**Q:** We added dynamic workflows to a Claude Managed Agents agent so it can process hundreds of documents. I assume tool calls made inside a workflow run stay on the run's own threads, and that I'd have to go and fetch them. Correct?

**A:** No fetching is needed. In Managed Agents (beta), a workflow run's threads cross-post their calls to the primary thread, just as subagent threads do, so they show up on the session stream.

Timing is the part to get right. Answer those calls as each event arrives, and do not wait for a `requires_action` idle first. Send `user.tool_confirmation` with `tool_use_id` for a call that needs approval, or `user.custom_tool_result` with `custom_tool_use_id` for a custom tool call.